Reading files and searching the web are the two abilities that sit beside GitHub access in one Claude Agent SDK recipe from Anthropic's claude-cookbooks repository. File reading is handled by the Read tool, labeled "Read Files" in the architecture diagram, and searching by the WebSearch tool. The diagram groups the pair under Tools, a branch distinct from the GitHub MCP Server. The agent drawn with this tool set is the Observability Agent.